**`events/stream` (MCP Events extension)**

`events/stream` is the JSON-RPC method that opens a push subscription in the Model Context Protocol (MCP) Events extension, defined by SEP-3415 (created 2026-10-05, Final status). The client POSTs the request to the MCP endpoint on Streamable HTTP, or writes it to stdin on stdio. The params name the event type, give its arguments and pass a cursor. `heartbeatMs` is optional and suggests a heartbeat interval.

```json
{
  "jsonrpc": "2.0",
  "method": "events/stream",
  "id": 1,
  "params": {
    "name": "email.received",
    "arguments": { "from": "*@anthropic.com", "redact_pii": true },
    "cursor": null,
    "maxAgeMs": 300000,
    "heartbeatMs": 15000
  }
}
```